**Briefing: what a `/market-trends` report is asked to contain**

The research-agent demo in Anthropic's anthropics/claude-agent-sdk-demos repository offers a slash command, `/market-trends`, for studying trends in an industry. This briefing covers the deliverable that its prompt requests.

*Report structure.* The prompt asks for four sections, in this order:

1. Executive Summary, which gives the key trends at a glance
2. Detailed Trend Analysis
3. Implications and Recommendations
4. Sources and Methodology

*Treatment of emerging trends.* The command limits the list to the top 5-7 emerging trends and puts the same five questions to each one. What is it? Why is it happening now? Who is driving it? What's the evidence? The fifth item is the trend's projected impact.

*Rating.* Each identified trend is to carry a "Trend Confidence Score", which takes one of three values: High, Medium or Low.

*Market baseline.* Ahead of the emerging trends, the command's framework has a part named Current State of the Market. It asks for the size of the market and its growth rate, the key players with their market share, and significant events that happened recently.

*Technology.* A separate part, Technology Trends, follows the emerging trends. Its three topics are new technologies entering the market, technology adoption curves, and disruption potential.

A reader who wants only the overview would turn to the Executive Summary, and one who wants to know how the findings were gathered would turn to the last section, Sources and Methodology.